Frequency has a cost when you time an agent job in self-hosted Claude Managed Agents. If a schedule fires every 30 minutes and a run hits a rate limit or another temporary error, the server makes no further attempt at that run. An hourly or daily schedule is treated differently, with new attempts at 2-minute intervals for as long as an hour. Retries apply only to scheduled deployments that run no more often than hourly.